On Claude Platform on AWS, the beta Delete Environment endpoint is reached at a regional `aws-external-anthropic` host, and the request is signed with SigV4. The call supplies the AWS access key pair, a session token and a workspace ID header, together with the version and Managed Agents beta headers.

```bash
curl https://aws-external-anthropic.$AWS_REGION.api.aws/v1/environments/$ENVIRONMENT_ID \
    -X DELETE \
    -H 'anthropic-version: 2026-10-21' \
    -H 'anthropic-beta: managed-agents-2026-04-01' \
    --aws-sigv4 "aws:amz:$AWS_REGION:aws-external-anthropic" \
    --user "$AWS_ACCESS_KEY_ID:$AWS_SECRET_ACCESS_KEY" \
    -H "x-amz-security-token: $AWS_SESSION_TOKEN" \
    -H "anthropic-workspace-id: $ANTHROPIC_AWS_WORKSPACE_ID"
```